Tomás coaches a youth soccer team and wants a pizza place booked for the end-of-season dinner. He likes the idea of an AI making the call, but he wonders whether the staff will think they're speaking to him, and whether they'll know the conversation is being kept.

PlaceCall, the Claude marketplace plugin that phones US businesses on a user's behalf, answers both questions at the start of the call. Each call opens by saying that the caller is an AI assistant and that the line is recorded. The person at the pizza place hears both points before the booking is discussed. Tomás doesn't have to write this disclosure into his request, since it is how every PlaceCall call begins, and afterward he receives a transcript along with the result.